# Maintainer briefing: the commerce-agents shopping agent manifest

**Subject.** Anthropic's commerce-agents repository defines the Managed Agents (beta) version of its shopping agent in `shopping-agent/agent.yaml`, found under `shopping-agent/managed-agents`. The file chooses the model and effort and lists 5 skills, 13 storefront tools and 7 presentation tools.

**Derived files.** The system prompt `system.md` comes from `shopping_agent.prompt.build_static_system`, and its header records how the two differ. The custom tools in `agent.yaml` come from `shopping_agent.tools.registry`. `scripts/check.py` compares both of them, along with the tool lists in the directory's README, against their sources. The MCP (Model Context Protocol) server takes its tool descriptions from the same registry when it starts.

**Skills.** The manifest points at `../../skills/`, so an edited skill goes out with the next deploy. The platform loads skill bodies through the built-in `read` tool, which is why `read` is the only built-in agent tool that the manifest enables.

**Shipping a change.** `scripts/deploy_managed_agent.sh` resolves the manifest with `commerce_common.manifest` and posts it, but it defaults to a dry run:

```bash
# prints the /v1/agents body only
scripts/deploy_managed_agent.sh shopping-agent/managed-agents/shopping-agent

export ANTHROPIC_API_KEY=<API_KEY>
export STOREFRONT_MCP_URL=https://<YOUR_HOST>/mcp
scripts/deploy_managed_agent.sh shopping-agent/managed-agents/shopping-agent --live
```

The second invocation is the live one. It uploads the five skills, creates the agent and prints the agent's id.